**Worked Example: Reviewing a Zoom Integration for a Large Account**

Suppose a developer maintains a Zoom integration that lists records through the REST API, signs users in with User OAuth (each user authorizes the app), and receives webhooks. The integration is about to be used with a large Zoom account. The developer reviews it against the REST API troubleshooting guide in the Zoom plugin for Claude, from Anthropic's knowledge-work-plugins repository, and finds four things.

*One paging helper for every endpoint.* The helper sends `page_number` and `page_size` on all list calls. The guide says that this pair applies to some Zoom endpoints, while others page with `next_page_token`. The developer checks which style each endpoint uses and supports both.

*An assumption of completeness.* The listing code treats whatever comes back as the full set. For large accounts, the guide says to "always code defensively for partial results", so the developer removes that assumption.

*A permissions failure.* One call returns an error containing `does not contain scopes`. Scopes are the permissions granted to a token. Following the guide, the developer adds the missing scopes in Marketplace, and because the app uses User OAuth, the developer also has its users re-authorize.

*A thin webhook handler.* The endpoint that receives Zoom's event notifications processes every request as it comes, with no signature check and no case for `endpoint.url_validation`. The guide calls for both: handlers should verify signatures and should handle `endpoint.url_validation`. The developer adds the verification and the missing case before connecting the large account.